Customers of a product built on Claude can get Anthropic's most capable models, such as Claude Fable 5.2, with zero data retention and with automated safety monitoring that helps detect sophisticated misuse, provided they are eligible. Anthropic opened this to companies building on Claude as a public beta on December 17, 2026. The arrangement that combines the two is called Enterprise Frontier Safeguards, abbreviated EFS, and its zero data retention form is EFS ZDR.